Two people at a game studio need the same credential. Aiko wants to switch off a federation rule for one workspace by hand from her laptop today. Devon is writing a cleanup job that will do the same thing later without a person at the keyboard. Neither knows where the token comes from.

The Claude API's Remove Federation Rule Workspace endpoint, which disables a federation rule for a workspace, demands an OAuth access token scoped `org:admin`. There are two ways to obtain it. One is a login command:

```bash
ant auth login --scope org:admin
```

The other is a workload identity federation rule. Aiko picks the command, and Devon picks the federation rule for his job. An Admin API key is no substitute for either, because the endpoint does not accept one.